Every Friday, a university media technician downloads the week's lecture recordings from Zoom by hand and copies them into the department's cloud bucket. She would like the files to arrive there automatically, and faculty are asking for the transcripts too.

Two entries in the Common Use Cases table of `zoom-general`, a reference skill in the partner-built Zoom plugin for Claude, match her needs. Recording & Transcription covers downloading recordings and getting transcripts. Recording Download Pipeline covers auto-downloading recordings to your own storage, such as S3 or GCS.

Both use the same pair of plugin skills, `zoom-webhooks` plus `zoom-rest-api`, so one combination serves both jobs. Webhooks are event notifications sent as HTTP POST requests to an endpoint she runs, and that endpoint must be public. The linked guides are `use-cases/recording-transcription.md` and `use-cases/recording-download-pipeline.md`. The plugin is in Anthropic's knowledge-work-plugins GitHub repository.